Legal teams that want Claude to reach their existing software gained two sets of tools in one release: more than 20 new MCP connectors, which link Claude to the legal software stack, and 12 practice-area plugins, which bundle the tasks lawyers run most often. Anthropic published the news in the Claude changelog, under the headline "Claude now connects to legal software with 20+ connectors and 12 plugins."